Roughly 25,000 tokens, or 100,000 characters, is the size past which a tool result is no longer handed to the model in full in the Claude Managed Agents beta. Take a `read` of a 180,000-character log. The model sees a shortened preview and a path, and the complete text is available by reading the file at that path. The place that holds it is the sandbox, where the oversized output was written automatically.